**Troubleshooting: captured requests return 400 when replayed on Claude Fable 5.2**

*Symptom.* You captured request bodies on an older Claude model and replayed them on Claude Fable 5.2 to measure preserved-thinking breaks, the cases where a replayed `thinking` block no longer matches its conversation. Some requests fail with a 400, and the cause is unclear.

*Cause 1: a request shape the model rejects.* Claude Fable 5.2 refuses the following before the preserved-thinking check runs, so these errors say nothing about history edits:

| Part of the request | Rejected value |
|---|---|
| `thinking.type` | `enabled` or `disabled` |
| `tool_choice` | forced, that is `any` or `tool` |
| Last message | an assistant prefill |
| `temperature`, `top_p`, `top_k` | any non-default value |

List these shapes in the capture, convert them, and only then replay.

*Cause 2: a tool or advisor that a capture cannot convert.* A `computer_20251124` tool returns a 400 on Claude Fable 5.2 outside Amazon Bedrock. So does any advisor other than `claude-fable-5-2` or `claude-mythos-5-2`. Measure this traffic on the model it currently uses, provided that model runs the preserved-thinking check.

*Cause 3: a real mismatch.* After the first two causes are excluded, consider the check itself. Claude Fable 5.2 enforces it for every account, as do Claude Mythos 5.2 and the 5.6 models, and none of them has a record-only mode. Claude Mythos 5.1 enforces it by default. When the check is enforced, the default result of a mismatched block is a 400, and the remedy is to find what changed in the system prompt, tool list or earlier messages.